**Q: I'm new to administering Claude Desktop on 3P, and our company manages it through the Enterprise Admin Console. Which screen lets me add our plugin catalog?**

What you're adding is called a plugin marketplace, a `marketplace.json` file that lists your organization's Claude plugins. In the Enterprise Admin Console, follow these steps:

1. Open **Organization settings**.
2. Go to the **Plugins** page under **Desktop 3P**.
3. Under **Plugin marketplaces**, click **Add**.
4. Fill in the entry. Its one always-required field is `source`, which is `"github"`, `"git"`, or `"url"`.
5. Click **Save changes**.

Users then see the marketplace as its own section of the **Plugins** page in Claude Desktop, labeled **Managed by your organization**.